Finding out why a plant made a bad part means pulling together four kinds of evidence: sensor history, inspection measurements, maintenance records and prior tickets. Anthropic's Claude for Manufacturing plugin, published on GitHub in anthropics/claude-plugins-official, has a skill that places all four on a single timeline whose alignment has been verified. Code performs the pattern checks, possible causal chains are put in ranked order, and an 8D corrective action report is drafted. That skill is called root-cause-capa.